An event caterer, Deon, has a tangled request in mind: three menus, two dietary lists, a changed headcount and a delivery window. Typing it all on a phone is slow. He also wants to check the numbers before Claude sees them, and he needs the answer as a table to paste into an order sheet.

Each of these points favours Claude's dictation over voice mode, the spoken conversation feature. For a long, messy request, speaking is faster than typing, and Claude can understand rough phrasing. Dictation puts Deon's speech into the message box as text, where he can correct the headcount before sending.

The reply also arrives as text. A plan, a table or a draft is easier to work with when he can see it, copy it or edit it.